**Simple one: how do I write a single repo in a Claude Tag Bundle's lists, and does the same format work for read-only access?**

Write it as `owner/repo`, for example `acme/api`. That names one repository on github.com, and `owner` is a GitHub organization.

It does work for read-only access. In fact `owner/repo` is the sole entry form accepted by both of a Bundle's lists, the write access list (`repositories`) and the read-only list (`read_only_repositories`). The remaining forms, `owner/*`, `host/owner/repo`, and `host/owner/*`, go only in the write access list. The Claude Tag API is in beta, and only Claude Enterprise organizations can use it.